Mei's code builds conversation history for a Model Context Protocol (MCP) server as a list of messages, each with a role and one text, image or audio block. Now a model reply contains both a sentence and a tool request, and her type cannot hold it.

Proposal SEP-1577 (created 2025-09-30) replaced the single `SamplingMessage` interface, used in `sampling/createMessage` requests, with a union by role:

```typescript
type SamplingMessage = UserMessage | AssistantMessage;

type AssistantMessageContent =
  TextContent | ImageContent | AudioContent | ToolUseContent;
type UserMessageContent =
  TextContent | ImageContent | AudioContent | ToolResultContent;
```

`AssistantMessage` has `role: "assistant"` and `UserMessage` has `role: "user"`. Either one's `content` may be a single block or an array, so Mei stores the sentence and the tool request together in one assistant message. A message with tool result blocks MUST NOT contain other content types. SEP-1577 is a historical record; the current specification is authoritative.